Finding sensitive content in a PDF, testing whether a redacted PDF still exposes sensitive text, and merging, splitting, extracting or editing pages are all tasks that one Claude marketplace plugin is listed as covering. That plugin is Omitly. According to its listing at claude.com/marketplace/plugins/omitly, the PDF tools it gives Claude are free and run on-device, on the user's own computer.